**Log check: how do I see whether Anthropic actually served git for a given session on my runner?**

A Claude Code self-hosted runner started with `--use-anthropic-git-proxy` writes one of two lines per session, provided it runs v2.1.267 or later. If Anthropic serves the session's git, you get a `[runner:session]` line containing `governed git ACTIVE`. If it doesn't, you get a single `[runner:warn]` line containing `the server withheld Anthropic-managed git for this session`.

When neither line appears, check the runner's Claude Code version. Anything older than v2.1.267 needs an update, since the git proxy requires that version or later. Self-hosted environments, where these runners execute cloud sessions inside your network, are in public beta on Team and Enterprise plans.